**Q: How should I lay out a comparison of agent configurations on the Claude API? Is one run each enough?**

One run can mislead, because agent loops are nondeterministic. The Claude Cookbook notebook "Cost Optimization on the Claude API" (August 9, 2026) compares configurations by model, effort level and prompt caching, and it runs two trials of each cached configuration. Every trial records passes out of 10 eval claims, request count, cost per task, cost per 10,000 tasks, and which cases were missed.

Identical settings gave different results. Cached Haiku scored 7/10 and then 4/10, and cached Sonnet at low effort scored 9/10 and then 8/10, missing different claims each time. For production, add trials until adjacent configurations stop swapping places between runs.